**Q: Are there on/off switches in a Claude API request that cost me the cached system prompt but spare the cached tool definitions?**

A: Three toggles behave that way in Claude prompt caching:

- Enabling or disabling web search
- Enabling or disabling citations
- Switching between `speed: "fast"` and standard speed

Each one leaves the tools cache valid and invalidates both the system cache and the messages cache. With web search and citations, the cause is that turning the feature on or off modifies the system prompt, and the cached messages that follow the system prompt are invalidated along with it. If you want a run of requests to reuse a cached system prompt and history, keep these three settings the same across them.